**Is pausing limited to streamed requests?**

Pausing isn't tied to streaming on the Claude API. An application that waits for one complete JSON response can receive a paused response, and so can an application that consumes server-sent events. An application that uses both modes therefore needs pause handling in both code paths. The condition is that the request enables the beta feature that permits pauses, Resumable Messages, whose beta header is `resumption-2026-10-08`.